A hobbyist who built a weather tool has put the package `weather-mcp` on npm and is about to list it as an MCP server. He wonders where vulnerability detection for his code takes place, and whether listing it adds a scan.

The MCP Registry, the official metadata repository for public MCP servers (in preview), hosts only metadata that points to packages; for example, it could map "weather v1.2.0" to `npm:weather-mcp`. The code and binaries live in a package registry. npm, PyPI, Docker Hub and other package registries perform their own security scanning and vulnerability detection, and the MCP Registry delegates scanning to them. For his server, npm is the package registry doing that work. Had he shipped a PyPI package or a Docker Hub image, that registry would fill the same role.